`SDKPermissionDeniedMessage` in the TypeScript Agent SDK describes a denied tool call. `tool_name` is the denied tool, `tool_use_id` is the ID of the `tool_use` block the denial answers, and `message` is the rejection returned to the model. The optional `agent_id` gives the subagent ID when the call originated inside a subagent. The optional `decision_reason_type` identifies the deciding component, such as `"rule"`, `"mode"`, `"classifier"` or `"asyncAgent"`, and `decision_reason` is a human-readable reason when available.

```typescript
type SDKPermissionDeniedMessage = {
  type: "system";
  subtype: "permission_denied";
  tool_name: string;
  tool_use_id: string;
  agent_id?: string;
  decision_reason_type?: string;
  decision_reason?: string;
  message: string;
  uuid: UUID;
  session_id: string;
};
```